Coding and research can give opposite verdicts on one upgrade. In Anthropic's tests, the newer model at `high` effort solved more SWE-bench Pro problems at a higher cost per solved task, while on a research benchmark it was cheaper per task at every effort level and earned a lower score. That comparison is Claude Fable 5.2 against Claude Fable 5.1. The earlier step, Claude Fable 5 to Claude Fable 5.1 at default effort, kept about the same SWE-bench Pro subset score for 43% less per solved task.